**Agent SDK environment variables for Claude Platform on AWS**

The Agent SDK reads the same environment variables as the Claude Code CLI. As a result, any program that spawns the Claude Code subprocess can target Claude Platform on AWS, the Anthropic-operated Claude API with AWS authentication. Three things must be exported before the call: `CLAUDE_CODE_USE_ANTHROPIC_AWS`, `ANTHROPIC_AWS_WORKSPACE_ID`, and one form of authentication, either `ANTHROPIC_AWS_API_KEY` or AWS credentials.

```bash
export CLAUDE_CODE_USE_ANTHROPIC_AWS=1
export ANTHROPIC_AWS_WORKSPACE_ID=wrkspc_01ABCDEFGHIJKLMN
export ANTHROPIC_AWS_API_KEY=your-workspace-api-key
```